Invoices, shipments and reports kept in a manufacturing ERP account can be read from Claude, along with BOMs (bills of materials) and routings, inventory and low stock, and three kinds of orders: customer, purchase and manufacturing. These are the areas covered, for reading only and not for editing, by the MRPeasy plugin in the Claude plugin marketplace, which works with MRPeasy accounts.